**Client-side tools keep the team clock fresh**

Client-side tools are tools that the developer's own code executes, as opposed to server-side tools that run during sampling on the server. In the Python Claude Cookbook recipe "Multi-agent teams under latency pressure and budgets", they refresh an agent's view of time. Every client-side call returns control to the harness, the code driving the Messages API loop, and the next request carries an updated line such as `[elapsed 192s / 600s]`. An agent that does more of its work this way has a more current clock.